Someone doing due diligence on a merger or acquisition who wants Claude connected straight to their own deals can look to the Claude marketplace. There, an MCP server offers AI-powered access to the data rooms kept in DealCentre AI, the Intralinks dealmaking platform. That server is listed as Intralinks DealCentre AI, at the address claude.com/marketplace/plugins/intralinks-dealcentre-ai.